Anthropic Support is the team responsible for Claude itself when you use Claude Models on Google Cloud (Anthropic managed), which is the Claude API run by Anthropic and reached through your Google Cloud project. Its scope includes the models, API errors, and rate limits. Instructions for getting help are at https://support.claude.com/en/articles/9015913-how-to-get-support. Your Google Cloud account, access, and billing fall outside that scope and belong to Google Cloud Support.